Some applications want to keep recent messages, or insert a message with particular instructions, right after the Claude Messages API summarizes a long conversation. Threshold compaction (beta, header `compact-2026-01-12`) normally writes the summary and carries on with the response. To get a stopping point between those steps where extra content blocks can be added, set `pause_after_compaction` to `true`:

```json
{"type": "compact_20260112", "pause_after_compaction": true}
```